**Updates for apt, dnf, and apk installations of Claude Code**

Claude Code installations that come from the apt, dnf, or apk repositories do not auto-update through Claude Code. New versions arrive through the machine's normal system upgrade workflow, using the package manager that performed the install.

Debian and Ubuntu (apt):

```bash
sudo apt update && sudo apt upgrade claude-code
```

Fedora and RHEL (dnf):

```bash
sudo dnf upgrade claude-code
```

Alpine Linux (apk):

```sh
apk update && apk upgrade claude-code
```